A help desk technician, Mateo, receives a ticket: an analyst added two plugins to Claude, and one works wherever she tries it, while the other responds in Cowork but does nothing in a normal chat. She suspects a faulty install.

The explanation lies in the kind of MCP server that each plugin references. A Claude plugin can bundle MCP servers, the components that connect Claude to tools, and these can be remote or local. Adding a plugin that references a remote MCP server makes it available everywhere. A plugin that references a local MCP server works in Cowork and Claude Code, but not in chat.

If the second plugin references a local server, its behavior is expected. Mateo can tell the analyst to use that plugin in Cowork or Claude Code, and to keep using the remote one anywhere.